Advolve, a B2B company that automates digital marketing with Claude, is credited with two headline results in Anthropic's case study. The first is a 90% reduction in operational work time. The second is a 15% increase in its customers' return on ad spend, a measure abbreviated as ROAS. Anthropic presents both figures as outcomes Advolve achieved by using Claude, which serves as the central orchestrator of Advolve's AI platform.